A developer at a bike rental startup, Lucía, wants her Claude-based assistant to check stock and book reservations by calling her own code. So far she has been scanning replies for phrases like "check availability" and triggering functions herself, which breaks often.

The "Tool use with Claude" module in the Claude Academy course "Claude with Google Cloud's Vertex AI" covers what she is trying to hand-build. It teaches tool functions and tool schemas, then handling message blocks and sending tool results. Later lessons deal with multi-turn conversations with tools and using multiple tools, which suits her pair of stock and booking actions.

The module also has lessons on the batch tool, tools for structured data, the text edit tool and the web search tool. Lucía will find it fourth in the course, with its own quiz at the end.